**Q: My `/code-review` runs in Claude Code started flagging cleanup items and CLAUDE.md convention issues on Opus 5.5. What changed, and can I control how many findings I get?**

Claude Code 2.1.290 changed `/code-review` at medium effort so that it also reports cleanup findings and CLAUDE.md conventions findings on models without tuned review settings. Opus 5.5 and Sonnet 5.5 are among those models.

The number of findings has its own flag, added earlier in Claude Code 2.1.288. `--max-findings <n>|all` makes `/code-review` report more or fewer findings than the usual limit:

```
/code-review --max-findings all
/code-review --max-findings default
```

Your choice persists: it is reused on later reviews until you pass `--max-findings default`.